Installing a Claude Code plugin with `/plugin install <plugin>@<marketplace-name>` requires the name of the marketplace, the catalog that lists the plugin. You can read that name in the session itself, since Claude Code displays it after adding the marketplace. The command that produces this output is:

```
/plugin marketplace add <owner>/<repo>
```

Consult "Plugin security and trust" before running it on a third-party repository, as Anthropic does not review those marketplaces.